**Q: My Claude agent already does web search and runs code. Can it use the advisor tool too, or do I need a separate loop for that?**

It can use all of them together. The advisor tool, which Anthropic introduced in beta on the Claude Platform on April 9, 2026, lets Sonnet or Haiku consult Opus for guidance, and it is just another entry in a Messages API request. An agent can therefore search the web, execute code and consult Opus in the same loop. Anthropic's example places the advisor entry in the `tools` array next to the others:

```python
tools=[
    {
        "type": "advisor_20260301",
        "name": "advisor",
        "model": "claude-opus-4-6",
        "max_uses": 3,
    },
    # ... your other tools
],
```